Before setting up a whiteboard integration for his small design studio, Rafael asks a practical question: what actually carries the connection between the AI assistant and the studio's boards, and does he have to find that piece separately?

For the Miro plugin for Claude Code, the piece is included. The plugin comes with the Miro connector, the component that links Claude to a user's Miro boards. The connector works through the Miro MCP server and uses OAuth, the authorization method for that link. So Rafael gets both parts in one plugin: the custom skills, such as /miro-browse and /miro-diagram, and the connector that reaches the boards. His own step is to connect the studio's Miro workspace. According to the plugin's listing, the plugin handles authentication, permissions and board formatting automatically.